Priya manages a small design studio and keeps her business records in Notion. Her business partner prefers Word files. Both want to know whether the payroll recap can arrive where they already work.

The plan-payroll skill in Anthropic's Small Business plugin follows the owner's stored output preference and supports docx, md, notion and canva. The content is the same in each form. A docx or md preference produces a DOCX or markdown file. A notion preference produces a Notion page created through the connector, at a named destination, never overwriting. A canva preference produces a Canva Doc created through the Canva connector, as a new design each run, named with the date, with tables turned into lists.

If Priya's preference is notion and Notion is not connected, the skill has Claude fall back to the visual artifact, an HTML page, and say that is why. The same applies to Canva.